A musician asks Claude for generative visuals with a calm, drifting feel and wonders how a loose request like that becomes working code. In Anthropic's algorithmic-art skill (anthropics/skills repository), the path runs from user request to algorithmic philosophy to implementation. An algorithmic philosophy is a written computational aesthetic that the code then expresses. The skill lists five steps for Claude:

1. Interpret the user's intent by asking what aesthetic is being sought.
2. Create an algorithmic philosophy of 4-6 paragraphs describing the computational approach.
3. Implement it in code, building the algorithm that expresses the philosophy.
4. Design appropriate parameters by deciding what should be tunable.
5. Build matching UI controls, such as sliders and inputs, for those parameters.

The skill treats each request as unique.